**I'm fetching one specific version of an Artifact from Anthropic's Compliance API. Am I right that I won't be told the size of the body up front in a `Content-Length` header?**

Yes, that's correct. The endpoint for this job is Download Code Artifact Version Content, which takes both the Artifact's ID and the version's ID in the path:

```
GET /v1/compliance/apps/code/artifacts/{artifact_id}/versions/{version_id}
```

The content of that single version is the response body itself, and it is streamed in chunks with no `Content-Length` header. An Artifact in this API is a page or site from a Claude product such as Claude Code, chat or Cowork, or a document made from a built-in Artifact type.